**Design note: mapping people and programs to roles in Claude organizations**

This note records how access is modeled for a company that uses Claude in three ways, and where each decision is made.

**Claude Enterprise organization (Claude apps such as claude.ai).** A member holds a single Claude Enterprise organization role. Primary owner, organization owner, and user are examples. Custom roles reach members through groups, and groups are owned by the parent organization, the container that holds linked organizations. Our access inventory therefore lists groups under the parent and organization roles under the Enterprise organization.

**Claude Console organization (building with the Claude API).** Roles come in two layers. The first is one organization role per member, for instance developer or admin. The second is a role for each workspace that the member is able to use. An engineer working in two workspaces thus has one organization role and two workspace roles, and the inventory needs a row for each.

**Programs.** A nightly job is not a person, so it is modeled as a service account, which is the Console organization's identity for software. Whether the job authenticates with Workload Identity Federation or holds a service account key, it acts as a service account.

**Cloud platforms.** One team uses Claude on a cloud platform. Who can use Claude there is determined by the cloud account's access controls, such as identity and access management (IAM), so that team's access review is carried out against the cloud account.